Six items make up a plain-verdict review of a plan that one Claude marketplace plugin says it provides. They are the damage put in numbers, the feedback loop that makes the damage grow, a circuit breaker and the point at which it trips, rules for a bad day that are written while calm, the plain honest check done first, and who holds the stop. The listing says this review is given on a request to have the Stress-Tester take a look, and the plugin is called "What If the Stress-Tester Built This."